**Q: In Claude Code's `autoMode` settings I put `"$defaults"` in `environment`. Does that cover the other lists too?**

No. Each section is evaluated independently, so include the literal string `"$defaults"` in every list you set: `environment`, `allow`, `soft_deny`, and `hard_deny`. It keeps the built-in rules that the auto mode classifier holds for that list. A custom `hard_deny` list needs its own copy:

```json
{
  "autoMode": {
    "hard_deny": [
      "$defaults",
      "Never send repository contents to third-party code-review APIs"
    ]
  }
}
```

Lists you don't set need no attention. Setting `environment` alone leaves the default `allow`, `soft_deny`, and `hard_deny` lists intact.